The `approval_state` of the source NCR (nonconformance report) gates anything customer-facing in the `root-cause-capa` skill of Anthropic's Claude for Manufacturing plugin. Under the contract in `shared/contracts/ncr.md`, an NCR that isn't `approved` blocks three things: the 8D corrective action report, the customer-facing pack and the redaction diff. The investigation itself may still proceed as a draft, because gathering evidence does not need to wait on the NCR's sign-off. Nothing built on an unapproved finding goes further than that draft.